The `effort` key inside `output_config` sets the effort level of a Claude Messages API request, meaning how many tokens Claude spends responding. When the request carries no value, the model's default level applies. This Python SDK call asks Claude Opus 5.6 for `medium` effort:

```python
client = anthropic.Anthropic()

response = client.messages.create(
    model="claude-opus-5-6",
    max_tokens=4096,
    messages=[
        {
            "role": "user",
            "content": "Compare queues and direct calls between services",
        }
    ],
    output_config={"effort": "medium"},
)

for block in response.content:
    if block.type == "text":
        print(block.text)
```

The loop prints only the text blocks of the response.